A pet-adoption site writes animal profiles with the legacy Claude Opus 5, and the volunteer developer must show the board what other models would cost. He also worries that a cheaper model means less room for text.

Base prices per million tokens, input / output, are:

| Model | Price |
| :---- | :---- |
| Claude Fable 5.2 | $8 / $40 |
| Claude Opus 5 (legacy) | $5 / $25 |
| Claude Opus 5.6 | $4 / $20 |
| Claude Sonnet 5.6 | $2 / $10 |
| Claude Haiku 5.5 | From $0.10 / $0.50 |

Room for text is equal: all five have a 1M-token context window and 128K max output on the synchronous Messages API. For one million input tokens plus one million output tokens, Claude Opus 5 costs $30, Claude Opus 5.6 costs $24 and Claude Sonnet 5.6 costs $12. The Claude Haiku 5.5 figure is a starting price.